**Q: Reviewing a pull request for our Claude Messages API client. It builds `tool_result` blocks with `"status": "completed"` and `"is_error": false` together. The two values agree, so is that fine?**

No, ask for one of them to be removed. A `tool_result` block can't have both a `status` field and an `is_error` field, whatever their values, and `is_error: false` counts as having the field.

`status` belongs to async tools, the feature that lets an application answer a slow tool call right away and send the outcome later. Its values already cover what `is_error` expresses: `failed` means the same as `is_error: true`, and `completed` means the same as a block with neither field. This block is valid:

```json
{ "type": "tool_result", "tool_use_id": "toolu_01", "status": "completed", "content": "Export finished." }
```